A school counselor keeps running into cases where he can't tell whether using AI is appropriate. No clear rule settles them, so he decides by instinct and second-guesses himself afterward.

The Claude Academy course "AI Fluency for pK–12 educators" teaches an approach for these cases: the Delegation-Diligence loop. It joins two competencies of the 4D Framework, Delegation and Diligence, and it is applied to working ethically with AI. Learners use it to protect student data and to navigate ethical gray areas in their practice, and they practice responsible data handling on everyday tasks. The counselor will find it in "Using AI responsibly," a part with 3 lessons that also covers the Description-Discernment loop for creating high-quality outputs. The course is meant for pK–12 staff as well as educators.